Someone responsible for the database at a furniture retailer asks what has to be saved after each chat exchange, and whether the saved history must be merged with anything that the assistant returns.

For `ShoppingAgent.stream_turn` in Anthropic's commerce-agents repository, no merge is needed. The `messages` argument is the conversation so far, ending with the user's message. The turn appends its context as a system message, covering the profile, cart, memory facts, page and clock. It then appends its assistant messages and tool results. All of this happens in place and without editing anything earlier, so the host stores the list as is.

```python
async for event in agent.stream_turn(messages, session, state):
    send(to_sse(event))
```

When that loop ends, `messages` is the record to save. A model before 5.5 gets a different loop, which sends the context as a second system block and compacts a long list.